# Troubleshooting Connectors API and Plugins API reads with a Compliance Access Key

These entries cover Claude Enterprise organizations that read the Admin API's Connectors API or Plugins API using a Compliance Access Key with `read:compliance_org_data`, while the Compliance API is on.

## Every connector endpoint returns 404 Not Found

Inspect the request headers. The Connectors API is a beta, and each call must include `anthropic-beta: ce-connectors-2026-09-16`; the endpoints answer 404 when it is absent. Also confirm that the organization can use the API at all, since it isn't offered to organizations that have HIPAA readiness enabled.

## The key does not read the organization you want

Check how the key is tied to organizations. A key restricted to a single organization reads that organization and no other. A key with no organization of its own has to supply the `organization_id` query parameter on every call. These rules govern Plugins API reads, and `organization_id` works the same way for connectors.

## An ID from one endpoint doesn't fit another path

Two identifiers are in play. Paths under `/v1/organizations/connectors` take `{connector_id}`, which is a connector's `id`. Paths under `/v1/organizations/connector_requests` and `/v1/organizations/connector_request_blocks` take `{directory_connector_id}`, which is the `directory_connector.id` of a request or block.

## An Activity Feed ID matches none of your connectors

In the `admin_connector_request_resolved` activity, which records decisions on connector requests, `mcp_server_id` points to the directory connector that was requested. Comparing it with a connector's `id` is the wrong join. When the decision was made in claude.ai, the value can also be an older identifier.

## You are making extra calls to identify members

Any Connectors API entry that names a member already includes that person's user ID, name and email address, so those three values can be read from the entry itself.